Code that a user must copy exactly before the agent finishes, a SQL query for instance, needs a different channel than a status line. The status notes that models such as Claude Opus 5.6 write between tool calls, called progress updates (shown through a Messages API beta, `thinking-display-updates-2026-08-18`), tell a watcher what was found and what happens next. For verbatim text in the middle of a Claude task, define a custom tool that Claude calls to send a message.